**Q: We've reshuffled our escalation chain and want legal holds refreshed on a different schedule. I assume both of those live somewhere in the litigation-legal plugin's profile?**

They do, in two different groups. In the practice profile of the litigation-legal plugin (Anthropic's claude-for-legal repository), the escalation chain sits under people, together with matter leads, the in-house team and outside counsel by matter type. The legal hold refresh cadence sits under workflow, which also covers matter workspaces, the portfolio log and the OC (outside counsel) status cadence. A third group, integrations, records the status of document storage, e-filing, calendar and Slack, plus fallbacks. You can change any of these with `/litigation-legal:customize`, which handles one change at a time.